Gabriel leads an infrastructure team and finds an identity provider registration in the company's Anthropic organization that nobody remembers adding. He wants to learn who set it up and who touched it last.

The Anthropic Terraform provider (public beta) exposes this history through read-only attributes of the `anthropic_federation_issuer` data source. `created_at` says when the issuer was created, and `updated_at` says when it was last updated. `archived_at`, if set, means that all rules referencing the issuer reject token exchange.

Each has a matching actor field: `created_by_actor_id`, `updated_by_actor_id` and `archived_by_actor_id`. These hold the tagged ID, prefixed `user_` or `svac_`, of the actor that created, last updated or archived the issuer.

```hcl
data "anthropic_federation_issuer" "unknown" {
  federation_issuer_id = var.federation_issuer_id
}

output "created_by" {
  value = data.anthropic_federation_issuer.unknown.created_by_actor_id
}
```